# Prompt review: two Claude Tag messages for a personal channel

Both drafts were written for a Slack channel containing one person and Claude Tag (Claude in Slack).

**Draft 1: chasing follow-ups**

```text
@Claude every Monday, remind me what I owe people.
```

Schedules run in UTC, so the message should carry a time and a timezone. The draft also omits the output format, any verification, and the condition for dropping an item. This version supplies them:

```text
@Claude every Monday at 9am Pacific, read this channel and post one line per thing I said I'd do that isn't done yet, with how long it's been open. Check anything linked before calling it done. Keep listing each item until I mark it with a ✅.
```

Each open commitment now gets one line with its age, linked work is checked, and items persist until marked.

**Draft 2: time away**

```text
@Claude I'm out next week, please cover for me.
```

Claude has nothing here to answer from. An out-of-office handoff should state who is covering, where each piece of work stands, what people should be pointed at, and what holds until the writer is back. Keep the `@Claude` opening, then name the covering teammate ("Marta is covering"), give statuses ("the billing migration is waiting on legal"), mention the pinned onboarding runbook, and set any hold ("Leave the pricing config alone until I'm back"). Finish with explicit instructions:

```text
While I'm out, when anyone asks here, answer from this message and the channel's history. Pause this channel's scheduled posts until I say I'm back.
```

The first sentence tells Claude what to draw on, and the second stops the scheduled posts until the writer returns.